**Following parallel tasks from spawn to result**

An application whose agent runs parallel tasks through subagents may need to know when each one begins and to collect the results once each one is done. The Claude Agent SDK supplies a hook event, a trigger for your own callback, at either end: initialization of a subagent fires `SubagentStart`, and its completion fires `SubagentStop`. Python and TypeScript developers can use both events.